**Q: I have my prompt, Claude LLM and tools ready. How is the XML agent itself assembled in LangChain 0.1?**

The Claude Cookbook's Python tutorial "Claude RAG agents with LangChain v1" (March 14, 2024, langchain 0.1.11) pipes four stages together with LangChain Expression Language (LCEL):

```python
from langchain.agents.output_parsers import XMLAgentOutputParser

agent = (
    {
        "input": lambda x: x["input"],
        "chat_history": lambda x: x["chat_history"],
        "agent_scratchpad": lambda x: convert_intermediate_steps(x["intermediate_steps"]),
    }
    | prompt.partial(tools=convert_tools(tools))
    | llm.bind(stop=["</tool_input>", "</final_answer>"])
    | XMLAgentOutputParser()
)
```

The stages are an input mapping, the `hwchase17/xml-agent-convo` prompt, a `ChatAnthropic` LLM with stop instructions, and an output parser. Two helpers are ones you define yourself: `convert_intermediate_steps` turns `(action, observation)` pairs into an XML string, and `convert_tools` joins `tool_name: tool_description` lines.